**Zoom Rivet install page redirect fails, callback throws an error. Where do I look?**

Start with two settings named in "Rivet Common Issues", the troubleshooting guide in the `rivet-sdk` skill of the Zoom plugin in Anthropic's knowledge-work-plugins repository. The first is `installerOptions.redirectUri`, which must exactly match the OAuth redirect set in the Marketplace. The guide's word is "exactly", so compare the two values character by character. The second is the `stateStore` value, which needs to be both configured and stable. These checks apply when install page redirects fail or the OAuth callback errors. The guide adds a third check for the same symptom: whether the receiver mode supports User OAuth.